**Q: Zoom told me my token "does not contain scopes", so I switched the scopes on in Marketplace. The token I already have should pick them up now, shouldn't it?**

A: It won't. The Token + Scope Playbook in the partner-built Zoom plugin, found in Anthropic's knowledge-work-plugins repository, states that "tokens won't gain scopes retroactively". Fixing a Zoom REST API error about missing scopes takes two steps, and both are required:

1. Enable the scopes for the app in Marketplace.
2. Obtain a new token.

You have finished the first step. The token in your hands was issued before the change, so it still lacks the added scopes. Request a new token for the app and use that one to call the endpoint again.